**Briefing: the pre-draft gate in `demand-draft`**

In Anthropic's claude-for-legal repository, the litigation-legal plugin's `demand-draft` skill puts a seven-item checklist, the pre-draft gate, ahead of any drafting of a demand letter. The skill instructs Claude to stop if the user doesn't engage with it and to proceed only when the user has engaged with each item. In its words, "A blank-acknowledged checklist is worse than no checklist."

1. **Privilege filter.** The user confirms that nothing on the intake's privilege-filter list will appear in the draft.
2. **Admission risk.** For each risk the intake lists, the user answers whether the phrasing is controlled or removed.
3. **Accord-and-satisfaction.** Starting from any risk flagged in the intake, the gate asks whether the demand inadvertently satisfies or accepts a separate claim.
4. **Settlement-communication posture.** The protections applicable in the forum are researched (FRE 408 in federal court, the state equivalent otherwise). The gate notes that protection comes from conduct and context, not merely from a label, so the draft is structured for its substance to support the chosen posture.
5. **Privilege waiver scan.** The question is whether any sentence will reveal the substance of internal legal analysis, as opposed to just the conclusion. A yes means rephrasing before drafting.
6. **Tone posture.** The intake's choice of relationship-preserving, measured or scorched-earth is confirmed. It will drive verb choice, framing and consequence language.
7. **Factual accuracy.** Every fact in the draft must be verified, not "probably true". Facts not yet verified are listed and flagged `[VERIFY: ___]` inline.